An event-planning startup copied a block of monitoring variables from another project into its agent server's environment long ago. One line sets `OTEL_LOGS_EXPORTER` to a value that nobody remembers choosing, and on 0.18.0 it never had any effect.

That changes with self-hosted Claude Managed Agents 0.20.0, which honors the variable that 0.18.0 ignored. The outcome depends on the value:

- `otlp` sends the server log to the OpenTelemetry collector, and lines in that log can identify people.
- `console` and `none` are also accepted.
- Anything else keeps the server from starting.

Unless the startup actually wants its server log exported, the developer should unset `OTEL_LOGS_EXPORTER` in the new release's configuration before upgrading. If export is wanted, `otlp` is the value that delivers the log to the collector.